**Q: First week with Claude Code. Where do I change the model, the color theme, and which account I'm signed in with? I expected one settings screen for all of it.**

Each has its own command, typed inside a session.

- **Model:** `/model` lets you view the active model or switch to another one.
- **Theme and other settings:** `/config` opens the configuration settings, such as theme, defaults and editor mode. `/settings` is an alias that opens the same thing.
- **Account:** `/login` and `/logout` handle authenticating, switching accounts and signing out.

A few Claude Code commands vary by platform and plan. Typing `/` on an empty prompt shows the commands available in your own setup.